**Moving an MCP-backed workload from single calls to a batch**

A team that queries a remote Model Context Protocol (MCP) server one Messages API request at a time can submit the same kind of work as a batch and keep the servers attached. The MCP tool calls cost what they would cost in regular requests. Such batched requests end as `errored`, though, when an organization admin has turned the beta MCP connector off in the Claude Console. The mechanism is the `mcp_servers` parameter, which the Message Batches API accepts in its requests.